Ruben, a database developer, has a Claude Code skill that checks schema migrations for risks. Migrations are tricky, so every time he invokes it he adds a plea to think the problem through carefully, and sometimes he forgets.

The request can live in the skill itself. A skill is a `SKILL.md` file of instructions that Claude Code loads when it is used, and including the word `ultrathink` anywhere in its content asks for deeper reasoning when that skill runs. No frontmatter field is involved, and the position of the word within the content doesn't matter.

```yaml
---
name: review-migration
description: Check a schema migration for risks
---

ultrathink

Review the migration in $ARGUMENTS and list anything that could break existing queries.
```

From then on, typing `/review-migration` followed by a file name carries the request each time.